**Four mistaken assumptions about building agents on Claude Models on Google Cloud (Anthropic managed)**

Claude Models on Google Cloud (Anthropic managed) is the Claude API run by Anthropic and reached through a Google Cloud project. Agent builders should check these four assumptions.

**"Going through Google Cloud means only custom tools."** The Messages API toolset is broad here: bash, text editor, code execution, computer use, browser use, memory, tool search, web search and web fetch, the last two with dynamic filtering. Web domain restrictions and custom tools, async tools included, are available too. The advisor tool, the browser and computer use SDK toolsets, and memory tool helpers are beta.

**"Long conversations have to be trimmed by hand."** Context editing, threshold compaction and on-demand compaction (with the tool runner compaction helper) are offered in beta, as are message threads and Resumable Messages. Mid-conversation system messages are available without a beta label, while mid-conversation tool changes and turn-scoped system messages are beta.

**"Removing a teammate's access shuts down their agents."** Claude Managed Agents sessions and scheduled deployments (beta) keep running after the creating identity's Google Cloud access is revoked. Each time a user is removed or a service account is rotated, review what that identity created.

**"After interrupting a session, I should message it to explain."** When the goal is to stop a running Managed Agents session, send a `user.interrupt` event and don't send a `user.message` event after it. Wait for the status to reach `idle`. A session that has no further use can then be archived or deleted.